A front-end developer already runs several local servers and wants to know which ports the demo shops will occupy, and where each demo keeps its web code.

The anthropics/commerce-agents repository has four vertical examples, which are runnable demos of its shopping and merchant agents. Each lives in `examples/<vertical>/` and contains four folders: `api/`, `data/`, `storefront-web/` and `merchant-web/`. The examples use ports 8000-8003, 3000-3003 and 3100-3103, so those are the ranges to check for conflicts.

Code that the verticals' APIs and web apps have in common is kept in `examples/demo_common/` and `examples/web-shared/`. The `examples/` directory is itself the npm workspace, and the eight web apps share it, so one command from the repository root installs them:

```bash
(cd examples && npm ci)
```